Switching risk detection off is no emergency brake for data cleanup in self-hosted Claude Managed Agents. Suppose an administrator notices that old session reviews and past checks are disappearing and disables the feature, which reviews agent sessions for risky acts. The removal keeps going, and it's permanent. What set it in motion was a value for `risk_detection.retention_age`, which starts deleting roughly a minute after the change is applied.